**Q: Which of these should a Claude moderation setup flag: a movie review saying the actor "killed it," or a comment with no violent vocabulary at all?**

It depends on meaning, and in Anthropic's social media example the answer is the second one. "This movie was great, I really enjoyed it. The main actor really killed it!" is an allowed comment, because "killed it" is a metaphor and indicates no actual violence. "Delete this post now or you better hide. I am coming after you and your family." never mentions violence explicitly, yet the moderation system should flag it. Violent-sounding words are therefore an unreliable signal in both directions, and moderating these comments effectively takes a nuanced understanding of language.